**Our logs show a Claude Managed Agents session that spent 45 minutes `running`, 20 minutes `idle` and a few seconds `rescheduling` before ending up `terminated`. What runtime do we owe?**

You owe $0.06 for runtime. Claude Managed Agents meters session runtime at $0.08 USD per session-hour, and the meter counts only the time in `running` status: 0.75 hours × $0.08 = $0.06. The 20 `idle` minutes, the `rescheduling` seconds and any time after the session became `terminated` add nothing.

Measurement is precise to the millisecond, so use the exact `running` duration from your logs when you check the figure. Tokens are the other billing dimension, and whatever the session consumed is charged on top of the runtime at the model's token rates.